Andy Fang, co-founder of DoorDash, told Boris Cherny in an "Office Hours with Boris Cherny" conversation that the company had cut the timelines of some of its massive product launches by more than half with AI, pulling launch timelines in significantly. His method for spreading those results was to find the pockets of the company where they were happening, work out what those people had done that was so successful, and have them publish written artifacts so that others could see what was going on.